**What a beta header does**

A beta header on Claude Platform opens up an experimental feature or new model capability ahead of its inclusion in the standard API. One example is `compact-2026-09-04`, required for background compaction, which summarizes a conversation while it continues. With the Python SDK, the value goes in the `betas` list:

```python
import anthropic

client = anthropic.Anthropic()
response = client.beta.messages.create(
    model="claude-opus-5-6",
    max_tokens=8192,
    betas=["compact-2026-09-04"],
    messages=[{"role": "user", "content": "Which fields should Recipe have?"}],
)
```